**Q: Am I right that "unanticipated problems" in Anthropic's clinical-trial-protocol skill aren't limited to medical events? Something like a confidentiality breach could count?**

Yes. A breach of confidentiality is one of the examples that the skill in anthropics/life-sciences lists for protocol Section 8.4, Unanticipated Problems. Two examples are clinical: a cluster of similar adverse events suggesting increased risk, and a single occurrence of serious injury that was not anticipated. The others concern how the study is run. They are a protocol deviation that increases risk to participants, loss of study drug or device, a participant complaint about research conduct that raises safety concerns, and an error in the informed consent process affecting participant rights or welfare.